An engineer parsing answers from CAISey, CAIS's assistant, finds small bracketed numbers after some sentences and needs to trace each one to a document. The file `providers/cais/ask-caisey.md` in Anthropic's Claude for Financial Advisors plugin explains the link.

A bracketed number such as `[1]` points at the entry in that answer's `citations` list whose `citation_number` is that number. The entry gives three things: `file_name` names the document, `page_numbers` gives its pages, and `citation_id` identifies the citation. To resolve `[1]`, the engineer looks in the `citations` list of the same answer for the entry whose `citation_number` is 1 and reads those fields. The plugin tells Claude to use them to write the citation after a value, as in this example:

```
[CAIS citation cite_0f3a9b27: Harbor Point Credit Fund - Offering Package.pdf, page 12]
```